On Monday morning, an operations assistant at a plumbing supply company faces three chores. A long PDF report has to become slides for a staff briefing, his rough notes from Friday's meeting have to look presentable, and a batch of supplier invoices has to be totaled.

Anthropic calls this cross-format work, and it is part of Claude's file creation feature, announced on September 9, 2025. Its three examples line up with his list. Uploading a PDF report returns PowerPoint slides. Sharing meeting notes returns a formatted document. Uploading invoices returns organized spreadsheets with calculations. In each case, the material goes in as one format and comes out as the one he needs. Anthropic says Claude handles the tedious work and presents the information how the user needs it.